**Decision guide: getting Claude Code Review on a draft or a fork**

Claude Code Review, the managed service that reviews GitHub pull requests in repositories where your Claude organization has enabled it, skips two kinds of pull request when reviews start automatically: drafts and pull requests from forks. Both can still be reviewed, but someone has to ask with a comment command. `@claude review` starts a single review. `@claude review always` starts a review and subscribes the pull request to reviews triggered by later pushes.

**Is it a draft, and do you want feedback before marking it ready?** Comment `@claude review`. Comment commands run on drafts, so there is no need to change the pull request's status first.

**Is it a draft, and do you want future pushes reviewed?** You can comment `@claude review always` now, but the subscription takes effect only once the pull request is marked ready for review. While it is still a draft, request any further review with another comment.

**Does it come from a fork?** The person who comments needs write access to the base repository, meaning the repository that receives the pull request. A contributor without that access has to ask someone who has it.

**Does it come from a fork, and do you want every push reviewed?** Plan on one `@claude review` comment per review. That remains necessary even after someone has commented `@claude review always`.

In every case the command must be a new top-level comment on an open pull request, written whole on one line at the start of the comment. Inline comments on a diff line, review bodies and edits to an earlier comment don't count, and comments from bots don't start reviews.